Being able to reference something from your own Go code doesn't mean it stays stable across minor releases of the Anthropic Go SDK for the Claude API. If that piece wasn't intended or documented for external use, a minor version may change it in a backward-incompatible way, and dependent code can stop working. Such pieces are library internals, a stated exception to the SemVer conventions that the package generally follows.